**Q: What do I type to get data-context-extractor going, and how do I get the mode I want?**

The wording of your request points to the mode. In the Data Analyst plugin's data-context-extractor skill (from Anthropic's anthropics/knowledge-work-plugins repository), Bootstrap Mode, which creates a new data analysis skill, lists triggers such as "Create a data context skill", "Set up data analysis for our warehouse" and "Generate a data skill for [company]". Iteration Mode, which improves a skill you already have, lists triggers such as "Add context about [domain]", "The skill needs more info about [topic]" and "Improve the [domain] reference". Replace the bracketed words with your own, for example "Add context about finance".